**The nCino MCP lists only two tools. Will I have to reinstall it whenever nCino adds something new?**

No. The nCino MCP connector, which links Claude to an nCino environment, exposes exactly two tools, `search` and `execute`. Instead of offering one tool per task, these two discover and invoke the underlying nCino capabilities. Because capabilities are found and called through those tools, new capabilities become available without reinstalling the connector. The short tool list therefore doesn't reflect a narrow range of tasks: the connector covers work such as searching help documentation, inspecting configuration, and changing feature flags or system properties in a registered sandbox.